The `research-start` skill of the legal-clinic plugin, in Anthropic's claude-for-legal repository, tells Claude to end a research roadmap with the next-steps decision tree described under `## Outputs` in CLAUDE.md, the plugin's configuration file. Claude is to customize the options to what the skill just produced. The five default branches are draft the X, escalate, get more facts, watch and wait, and something else, and they are "a starting point, not a lock-in." In the skill's words, "The tree is the output; the lawyer picks."